**Q: I'm an admin. A teammate says Claude isn't replying in one of their Slack group DMs. I assumed that once it's added, it always responds. Is that wrong, and can I control it?**

That assumption doesn't hold. Being included in a group DM doesn't guarantee a reply from Claude Tag, because who is in the group DM can change whether Claude answers there. Admins also have settings that stop Claude from answering in group DMs, so you do have control over this.

For your teammate's case, that gives you two things to check: the people in the conversation and those admin settings. When Claude does answer in a group DM, it acts with its own service accounts and the work bills to the organization.